**Finding the analyst coordinator and `dispatch_analysts` in the Research Desk workshop**

To staff its equity research desk, the head of research agent in Anthropic's Research Desk workshop (anthropics/cwc-workshops) dispatches one filing analyst per ticker through a custom tool that the app's own server fulfils. Participants looking for completed code for the `dispatch_analysts` tool, or for the analyst coordinator, will find both in a single solution file. It resolves the `TODO(workshop-N)` stubs numbered 3 and 4:

```
src/lib/provision.ts
```